**How do I tell whether a remote session from the Compliance API belongs to a person or to an agent? And what other basic fields will I see?**

Look at `agent_id`. In the `data` array returned by `GET /v1/compliance/apps/sessions/remote`, it identifies the automated agent that owns the session and is null for user-owned sessions. At most one of `user` and `agent_id` is set on any session, so you will never see both.

Each remote session (a Cowork session in an Anthropic-managed cloud environment) also has `id`, its identifier; `created_at`, the creation time in RFC 3339, UTC; `organization_uuid`, the UUID of its organization; and `claude_project_id`, the project that it is bound to, which is null when there is no project binding.